**Troubleshooting the Benchling connector in Claude**

The Benchling connector lets Claude search data in the Benchling R&D platform. These entries cover questions that can come up during setup and first use.

**The organization uses Benchling, but the integration is not accessible.**
Being a Benchling customer is not enough on its own. Check three criteria: Benchling AI (Deep Research) must be enabled in the tenant, the customer must have API access (V3 APIs, including the AI Agents endpoint), and Benchling remote MCP (Model Context Protocol) must be enabled for the tenant.

**Claude asks for a Server URL and the owner does not have one.**
The URL comes from Benchling. On a Claude Team or Enterprise plan, the Organization Owner goes to Admin settings > Connectors, clicks "Browse connectors", clicks "Benchling", and clicks "Add to your team". A link provided there leads to the Server URL. The owner pastes it into the field and clicks "Continue".

**The team suspects a setup step was missed.**
For a customer that meets all three criteria, setup consists of connecting Claude to the Benchling connector and authenticating with Benchling login credentials. No additional setup is required.

**Two colleagues ask the same question and one sees less data.**
Compare their permissions in Benchling. Claude can search experimental results, study data, notebook text and attachments, and structured records such as registry items, inventory and templates, but all results follow the access permissions already set in Benchling. A person sees only the data they are meant to see, so a colleague with narrower Benchling access can receive narrower results.